`claude_tag_credentials_not_enabled` is an HTTP 403 error code that the Claude API's beta Delete Bundle Credential endpoint for Claude Tag reports in `error.details.error_code`. It indicates that Bundle Credentials are not enabled for the organization. The credential can still be removed another way: an organization owner can delete it in claude.ai.